**Question:** Must EFS go on a brand-new workspace? I'd rather not create another one.

**Answer:** A new workspace isn't required. Claude Platform lets you turn on Enterprise Frontier Safeguards (EFS) for a workspace that already exists, but you follow a separate procedure, called Existing workspaces and Legacy ZDR (Zero Data Retention), in place of the usual creation steps.

Weigh one drawback first. EFS turns on Access Transparency, which records when Anthropic personnel access covered data. If the existing workspace carries traffic, some of its requests can remain outside Access Transparency's coverage, and that gap can last for as long as those requests are kept.